Web search tools sitting idle in a Claude Sonnet 5 application point to two fixes. First, the prompt can explain clearly why the model should search and how to do it, and the same explicit when-and-how guidance applies to any other underused tool. Second, the developer can check the setting that trades intelligence against token spend. In agentic search and coding, tool usage is substantially greater when that setting, the effort parameter, is at `high` or `xhigh`.